A research coordinator named Adaeze hears that her company's cross-app search favors certain apps depending on the question. She worries that an answer buried in an old email will be ignored because email ranks low for her kind of question.

The source-management skill in Anthropic's Enterprise Search plugin does set priority orders, on the reasoning that different query types benefit from searching certain sources first. It defines an order for each of five types: decision, status, document, people, and factual/policy queries. It also sets a limit on how Claude should use those orders: "Use these priorities to weight results, not to skip sources." Under that instruction, a low rank does not remove a source from the search. Email sits fifth for people queries, for example, but that placement affects weighting only, so Adaeze's connected mailbox is not skipped because of it.